**Q: I'm about to start the Foundation Building bit of the Claude Academy student course and want to know what I'll be asked about myself. Also, what are "red lines"?**

"Red lines" are the situations where you absolutely will not use AI. They are one of five things you think through in the Foundation Building exercise in Lesson 5 of Claude Academy's AI Fluency for Students, where you explore your values and boundaries:

- Your core values around learning, integrity and achievement.
- Your red lines.
- Areas where AI support feels appropriate and beneficial.
- How you want others to perceive your AI use.
- What kind of professional you want to become.

You work through these offline and jot down initial thoughts toward a practical policy for your AI use.